**Q: We want Claude to open a session under each new top-level Slack message. Which channels should my Claude Tag rollout script skip?**

That behavior is the `thread` reply mode, and the Claude Tag API (beta, Claude Enterprise organizations only) never offers it in three kinds of channel:

* Channels where Claude hasn't been used, including one that the same request sets up
* Code channels, which are channels started from another, parent channel
* Channels shared with another organization or across workspaces

Your organization might also lack `thread` altogether, so test it on one eligible channel first. If you planned to fall back on `always_awake`, the mode in which Claude doesn't stop reading the channel on its own, note that it might not be available in a given channel either.